Telling the agent at what point a job calls for a workflow run is part of writing the `system` prompt for a self-delegating Claude Managed Agents (beta) coordinator. A research assistant might be told: "When a request needs dozens of sources read, start a workflow run that reads them in parallel and combines the findings." The line belongs there because the basic `{"type": "self"}` configuration leaves dynamic workflows on through `"workflows": {"type": "enabled"}` in the `multiagent` block. A one-question-at-a-time agent that merely delegates reading to itself drops the line and disables workflows, except where a question covers hundreds of documents.

```python
"workflows": {"type": "enabled"}  # Python SDK, inside multiagent
```